`init completed successfully` is the final log line when setup passes for a Claude Enterprise MCP tunnel on Docker Compose. At that point `data/` holds the certificate authority and the server certificate for the proxy. The setup token reaches the `setup` service through an exported variable named `API_TOKEN`, and the command runs in the install's deployment directory:

```bash
(
  printf 'Setup token: '; read -rs API_TOKEN; echo
  export API_TOKEN
  docker compose run --rm -T -e API_TOKEN setup </dev/null
)
```